**Q: As far as I know, everything in the Claude Agent SDK goes through one `query()` generator. Is there really no other way to structure a back-and-forth conversation?**

There is another way. The V2 Session API, whose names follow the pattern `unstable_v2_*`, uses separate `send()` and `stream()` calls instead of a single `query()` generator.

Anthropic's `anthropics/claude-agent-sdk-demos` repository has a demo devoted to it, called Hello World V2. Its examples show the `send()`/`stream()` split along with patterns for multi-turn conversation and session persistence, which matches the back-and-forth case you're describing. The demo has its own directory and setup instructions. Treat it as learning material, because the demos in that repository are for local development only and should not be deployed to production or used at scale.